**How to get onto the Claude Max plan from any starting point**

Claude Max is a paid plan for individual consumers, offered in two usage tiers called 5x and 20x. Everyone picks one of those tiers on the way in, but the surrounding steps depend on whether you already have a Claude account and which plan it is on.

*If you have never used Claude:*
1. Go to claude.ai.
2. Create a new account.
3. When onboarding offers plan choices, select the Max plan option.
4. Pick the 5x or the 20x usage tier.
5. Enter your payment information.
6. Confirm the subscription.

*If you use Claude on the free plan:*
1. Log in to your Claude account.
2. Select "Upgrade to Max."
3. Pick the 5x or the 20x usage tier.
4. Enter your payment information.
5. Confirm the subscription.

*If you already pay for Claude Pro:*
1. Log in to your Claude account.
2. Select "Upgrade to Max."
3. Pick the 5x or the 20x usage tier.
4. Confirm the upgrade.

The three paths differ in two places. A newcomer finds Max inside the onboarding process that follows account creation, whereas free and Pro users both start from "Upgrade to Max" after logging in. The steps for new and free users include entering payment information, while the Pro path goes straight from the tier choice to the confirmation. For a Pro subscriber, the switch to Max happens immediately once the upgrade is confirmed.